**Picking a beta header by asking where the tool's definition lives**

Before changing Claude's tools mid-conversation on the Claude API, check one thing: is the tool already declared in `tools`, or does its definition travel in the system message? A declared tool needs only its name in a `tool_addition` block to be offered, or in a `tool_removal` block to be withdrawn. For that case either beta header is enough, `mid-conversation-tool-changes-2026-07-01` or `inline-tools-2026-09-15`. A definition written inside the `tool_addition` block narrows the choice to `inline-tools-2026-09-15`. Platform support differs from one header to the other.